To tell test cases apart, a developer of a Claude-powered language-learning chat partner pastes difficulty, learner language and annotator comments into each case ID. The IDs have become unreadable.

The `/claude-api build-eval` layout has separate places for these in `results.jsonl`. The `tags` list is ordered. `tags[0]` is the primary grouping key, such as topic, task type or difficulty bucket, and becomes the section header in the eval table. Further tags render as chips next to the prompt in both the eval and transcript views. Labels needed to read a score (difficulty, source, user segment, language) go there. Sidecar data such as provenance IDs or raw annotator notes goes in `meta`, which is carried through but never rendered.

```json
{"prompt_id": "chat-22", "tags": ["ordering-food", "beginner", "spanish"], "meta": {"annotator_note": "ambiguous tense"}}
```